Consider a GitHub assistant on `claude-opus-5-6` that needs built-in tools and GitHub's MCP tools but has no use for the web. Claude Managed Agents covers this with two entries in one `tools:` array on the Ruby SDK's `client.beta.agents.create`. The first, `agent_toolset_20260401`, defaults to the `auto` permission policy and disables both web tools; the second is an `mcp_toolset`. Enable `web_fetch` or `web_search` only when the job needs the web.

```ruby
client.beta.agents.create(
  name: "GitHub Assistant",
  model: :"claude-opus-5-6",
  mcp_servers: [{type: "url", name: "github", url: "https://api.githubcopilot.com/mcp/"}],
  tools: [
    {type: "agent_toolset_20260401",
     default_config: {permission_policy: {type: "auto"}},
     configs: [{name: "web_fetch", enabled: false}, {name: "web_search", enabled: false}]},
    {type: "mcp_toolset", mcp_server_name: "github"}
  ]
)
```